`generate_prompt_with_examples(schema, query)` builds the few-shot prompt, meaning a prompt with sample input-output pairs, in the Claude Cookbook guide "Text to SQL with Claude" (September 23, 2024). The Python function stores question and SQL pairs in a string named `examples` and places them in `<examples>` tags between the schema and the query. It returns this template:

```python
return f"""
You are an AI assistant that converts natural language queries into SQL.
Given the following SQL database schema:
<schema>
{schema}
</schema>
Here are some examples of natural language queries and their corresponding SQL:
<examples>
{examples}
</examples>
Now, convert the following natural language query into SQL:
<query>
{query}
</query>
Provide only the SQL query in your response, enclosed within <sql> tags.
"""
```